**Decision Guide: Matching a Need to Anthropic's "Claude Code in Financial Services" Webinar**

Anthropic's on-demand webinar "Claude Code in Financial Services: From Analyzing Data to Modernizing Legacy Systems" covers several topics. This guide pairs common interests with the part of the session that addresses them.

**If the interest is trading data, risk, or regulation,** the relevant part is the coverage of financial services best practices. Anthropic lists these as workflows for trading data analysis, risk modeling, and regulatory compliance.

**If the interest is older code and mainframes,** the legacy code modernization portion applies. It presents practical approaches to two kinds of project: COBOL-to-cloud migrations, in which legacy COBOL systems move to the cloud, and mainframe modernization.

**If the aim is to shorten a migration or to spend less effort reviewing code by hand,** Anthropic says the webinar gives actionable guidance on both, namely achieving faster migrations and reducing manual code review overhead.

**If the question is what banks do,** Anthropic states that the session shares proven best practices drawn from major banks.

**If the viewer wants to see Claude Code at work and see results measured,** the live demonstrations are the part to watch. Anthropic characterizes them as real examples of Claude Code handling complex financial datasets and system architectures. It also says that they show quantified improvements in migration speed and in code efficiency.

A team planning to move a COBOL system to the cloud, for example, would find three of these parts relevant: the modernization approaches, the guidance on faster migrations, and the demonstrations that quantify migration speed.